A museum educator has a loose notion for a new family program. She cannot yet write a proper brief, and she is unsure what to type first.

Anthropic suggests two prompts for evolving an idea into an output with Claude Fable 5 in Claude Cowork. The first asks Claude to interview the user:

"Before you start, ask me everything you need to know to get this right."

The second asks for directions:

"Here is roughly what I want. Give me three ways you could take it, with a quick sample of each."

With the first prompt, she answers questions in place of composing a brief. With the second, she gets three samples to compare. When the task then begins in the same conversation, Claude Fable 5 already carries the goal, constraints and decisions she settled there.